**`controls/panel.fasta` in the binder-gauntlet workflow**

`controls/panel.fasta` holds the control sequences of the PD-L1 reference panel in binder-gauntlet, a skill in the anthropics/life-sciences repository. In the workflow, Claude writes this file from the database entries that the sample's script, `fetch-sample.sh`, has downloaded. Each record notes the chain and the residue range it came from. All sequences in the panel are public.

```bash
mkdir ~/binder-run && cd ~/binder-run
sh <path-to-this-repository>/binder-gauntlet/sample/fetch-sample.sh
```